**I'm new to the claude-code-monitoring-guide repo and haven't opened the sample report yet. What does it actually look like, start to finish?**

The sample Claude Code Productivity Report, in sample-report-output.md, covers a single week, June 1, 2025 to June 7, 2025. It opens with an executive summary and then moves through usage metrics, Linear integration metrics, cost analysis, actionable insights, recommendations and a session duration distribution. Charts are written as Mermaid code blocks inside the Markdown. The cost section, for example, uses this block with sample values:

```mermaid
pie
    title Token Usage Distribution
    "Input Tokens" : 3245670
    "Output Tokens" : 2156780
```

All values are sample data.